**Our stack mixes Claude Haiku 5.5 with a few other Claude models. Do I have to open each model's page to track which ones are nearing retirement?**

One page covers them all. Anthropic's "Model deprecations" documentation lists the lifecycle status and the retirement commitments for every Claude model, Claude Haiku 5.5 included. Lifecycle status tells you where a model stands, and the retirement commitment tells you how long you can count on it.

For Claude Haiku 5.5 (`claude-haiku-5-5`), released on October 7, 2026, the status is Active (latest) and retirement is set for no sooner than October 7, 2027. Look up your other models on the same page to get their equivalents.